`read:compliance_review_cases` and `write:compliance_review_cases` are the two scopes behind the beta Safety Cases API on Claude Platform. The first allows a key to list and read Safety Cases and Safety Notices. The second allows it to respond to a Safety Case. Nobody selects these scopes by hand: a Console Admin API key receives both automatically when it is created while the Safety Cases API is available to the organization.